Limited output is the reason that both retail shopping assistants and travel search count as non-promptable on Claude Platform, which classifies offerings built on Claude as promptable or non-promptable. Both products let end customers describe what they want in their own words. The shopping assistant sends back matching listings from the developer's catalog, and travel search sends back hotels or flights from the developer's inventory. Accepting freely worded requests therefore does not by itself make an offering promptable. A shopping assistant does become promptable if Claude's unrestricted replies are returned alongside the listings.